New information, not whim, should be what moves items up or down a product roadmap. So whenever a user wants to reprioritize, meaning to change the order or priority of items, Claude is instructed always to ask what changed. The instruction is one of the tips in roadmap-update, a skill that ships in Anthropic's product-management plugin.